**Headers of the Delete project document endpoint**

Delete project document, the Claude Compliance API endpoint at `DELETE /v1/compliance/apps/projects/documents/{document_id}`, has two listed request headers. The first, `anthropic-version`, is a string. The second, `x-api-key`, is also a string but is optional. Anthropic's example curl request for this permanent hard delete sets `anthropic-version: 2026-10-21`, leaves out `x-api-key`, and sends a compliance API key in an `Authorization: Bearer` header.